Fatima, who manages endpoints for an architecture studio, has switched off the option that lets the model provider review risky actions. She assumes the app still screens everything by itself and asks a colleague to confirm.

That holds only in part. With Claude Desktop on third-party (3P) and an LLM gateway, the boolean key `inferenceGatewayAutoModeServerChecks` (since version 4.16336.0) sends session details so the provider checks risky actions. While it is off, Manual shell commands in the Claude tab get no check at all. A built-in check reviews other risky actions, but only until Anthropic ends it. After that, apps ignore the off value for those other actions.

To have Manual shell commands checked, Fatima turns the key on. To keep session details from the provider in Code, she turns off **Allow Auto mode**, the setting in favor of which this key is deprecated.